Picture a console program that lets its user watch a reply appear and afterward needs the whole message. Reading the Claude API stream twice would cost two requests, since each pass sends a new one. The C# SDK covers both needs in one loop: text deltas are written out as they come, while a `MessageContentAggregator` collects the events for the final `Message`.

```csharp
var aggregator = new MessageContentAggregator();
await foreach (RawMessageStreamEvent streamEvent in client.Messages.CreateStreaming(parameters).CollectAsync(aggregator))
{
    if (streamEvent.TryPickContentBlockDelta(out var delta) && delta.Delta.TryPickText(out var text))
    {
        Console.Write(text.Text);
    }
}
Message message = aggregator.Message();
```